A gap of less than 10 points between the top and bottom composite lead scores means the CRM offers no signal to rank on. Presenting such a list as a ranking would mislead, and the stated risk is that a false ranking sends the business owner to call the wrong person. Claude's instructions for this case are to drop the ranking claim, tell the owner plainly that the signals are empty, and order leads by CRM facts. In Anthropic's small-business plugin, the lead-triage skill calls this the flat-score path.